After moving a travel-itinerary generator to a current Claude model, a developer turned down how deeply the model thinks and saw a good drop in cost. A second reduction saved less, and her eval scores began jumping around between runs. She wonders whether to go lower still.

The setting she is changing is Claude's effort level, and this pattern is the expected one in an eval-driven cost-reduction search. Savings from lowering effort saturate stepwise: each step down saves less than the one before, while variance grows. The descent should stop once differences fall inside the noise band, the range of chance variation in the eval's results.

She measures each step on her own eval and stops descending at that point. She also re-checks prompt caching after every effort change, confirming that `cache_read_input_tokens` is nonzero in responses, because a broken cache can look like a cost regression caused by the model.